**I hit Ctrl-C during an apply that was creating an Anthropic workspace. State doesn't list it, so it was never created, right?**

Not necessarily. With the Anthropic Terraform provider, an interrupted apply, a server error or a dropped connection can each leave an object that exists even though Terraform state has no record of it.

Check whether the workspace exists before you apply again. If it does, import it with an `import` block that carries its ID:

```hcl
import {
  to = anthropic_workspace.research
  id = "wrkspc_01AbCdEf23GhIj"
}
```

Run `terraform plan` to check the result, then `terraform apply` to finish the import. If you skip this step, the next apply can create a duplicate or fail.